**What goes on the machine that runs the upgrade?**

*Question:* I'm new to operating self-hosted Claude Managed Agents and I'm setting up a box to run the upgrade to 0.20.0 from. What should be on it before I start?

**Answer:** Two things are needed whether you deploy on Kubernetes or Docker Compose. The first is the new release's archive, which comes as a `.tar.gz` file. The second is `age`, an encryption tool (https://age-encryption.org) that the backup commands rely on. Install version 1.4.0 or later, and if `age` is already present, check its version against that minimum.

Kubernetes deployments need one more tool on the same machine: `pg_dump`, matching the major version of the database server.